Ingrid looks after a legacy billing system whose core module is one enormous source file. To get Claude to see all of it, she has been splitting the file into temporary pieces by hand.

Claude Code applies a token limit to file reads, and the default is at least 25,000 tokens. The environment variable `CLAUDE_CODE_FILE_READ_MAX_OUTPUT_TOKENS` overrides that default, which helps when larger files need to be read in full. Ingrid picks a number that suits her module:

```bash
export CLAUDE_CODE_FILE_READ_MAX_OUTPUT_TOKENS=60000
claude
```

The number isn't an absolute ceiling. A read that Claude makes with the `allow_large` parameter can go past the limit when the context window has room.